**`mcpServers` and `cloudflaredEgressCIDRs` under `networkPolicy.egress`**

`networkPolicy.egress.mcpServers` lists pod label selectors or CIDR ranges covering your upstream MCP servers, and `networkPolicy.egress.cloudflaredEgressCIDRs` separately allows cloudflared to reach the tunnel edge. Both belong to optional egress restriction in Anthropic's Helm chart for Claude Platform MCP tunnels (research preview), switched on like this:

```yaml
networkPolicy:
  egress:
    enabled: true
```

Once it is on, `mcpServers` has to be populated. Ingress needs no opt-in, as `networkPolicy.ingress.enabled: true` denies it to the proxy pod by default.